Before a holiday freeze, an engineer at a ticketing startup wants to know how long the certificate on her Claude connector remains valid. She installed the connector on Kubernetes with Helm and a setup token.

On a Helm install of the MCP tunnel stack for Claude Enterprise, she reads the server certificate's date from the cluster with this shell command:

```bash
kubectl -n mcp-tunnel get secret mcp-tunnel -o jsonpath='{.data.tls\.crt}' | base64 -d |
  openssl x509 -noout -enddate
```

It pulls `tls.crt` from the `mcp-tunnel` secret, decodes it from base64 and prints the end date. If her install had a different name, she would substitute it for `mcp-tunnel`.

With working renewal, the date is about 30 days away or more. A closer or past date means she should troubleshoot a certificate that expired or didn't renew.